# How to run Steps 2 to 4 of the research-agent PDF skill's non-fillable form workflow

These instructions follow FORMS.md in the PDF skill of the research-agent demo, part of the anthropics/claude-agent-sdk-demos repository. They apply to a PDF without fillable fields, once its pages have been converted to PNG images and examined. Run each script from the directory that contains FORMS.md, and complete the steps in order.

**Step 2: describe the fields and draw them.** Write `fields.json`, which records the form fields and their bounding boxes (rectangles around each label and each entry area). Then create one validation image per page:

```
python scripts/create_validation_image.py <page_number> <path_to_fields.json> <input_image_path> <output_image_path>
```

Red rectangles on the output mark where text should be entered, and blue rectangles cover label text.

**Step 3: validate the boxes.** Begin with the automated check:

```
python scripts/check_bounding_boxes.py <JSON file>
```

The script verifies that none of the bounding boxes in `fields.json` intersect and that the entry boxes are tall enough. When it reports errors, reanalyze the fields involved, adjust their boxes and iterate until no errors remain.

Next, look at the validation images themselves. If any rectangle looks wrong, fix `fields.json`, regenerate the images and verify again. Repeat that cycle until the bounding boxes are fully accurate.

**Step 4: produce the filled form.** The last step adds annotations to the PDF using the information in `fields.json`:

```
python scripts/fill_pdf_form_with_annotations.py <input_pdf_path> <path_to_fields.json> <output_pdf_path>
```

The filled-out PDF is written to the output path given as the third argument.